**Plain markdown decks, best up to about 500 cards**

Decks above 500 cards are where a single-file markdown format stops being optimal, though typical law school decks fit it fine. Under that format, every subject gets its own file at `flashcards/[subject]/cards.md`, and each card carries its scheduling data inline in fields such as these:

```markdown
**Bucket:** new
**Last reviewed:** —
**Next review:** [today's date]
```

This is how `/law-student:flashcards`, the flashcards skill of the law-student plugin in Anthropic's claude-for-legal repository, stores a student's cards.